An executive assistant had Claude save a reply in her mailbox, tidied her folders over lunch, and then pressed Open on the draft. Outlook refused. She asked IT what the add-in does at that moment.

When Outlook refuses to open a draft that Claude for M365 saved in the mailbox, the add-in asks Microsoft Graph whether the draft still exists. What is reported depends on the answer. If Graph says the draft is gone, both the metric that counts the press and usage events say so. The metric is sent to Anthropic with the add-in's other metrics.

If Graph doesn't say the draft is gone, the metric records one of two outcomes: Graph said that the draft still exists, or the add-in couldn't find out. That label appears on the metric only, and usage events and traces don't include it.